**Do I run every custom tool call that shows up on the stream?**

*My Managed Agents loop in Python sees `agent.custom_tool_use` and executes the tool immediately. I assumed that the event means "go ahead".*

Check `evaluated_permission` first. In Claude Managed Agents (beta), this field on an `agent.custom_tool_use` event decides whether you run the call. The cases are `allow` (run it), `ask` (get a decision first) and `deny` (do nothing, since the server answers). The event's `name` identifies the tool and `input` holds its arguments.

```python
if event.type == "agent.custom_tool_use":
    match event.evaluated_permission:
        case "allow":
            output = call_tool(event.name, event.input)
        case "ask":
            approved = approved_by_user(event.name, event.input)
        case "deny":
            pass
```

You write `call_tool` and `approved_by_user` yourself. This fragment shows the branching only. The client still sends `user.tool_confirmation` for `ask` calls and `user.custom_tool_result` for each tool it runs.